**Running a vetted connector tool with no classifier review**

Setting a connector tool's `toolPolicy` to `"allow"` in `managedMcpServers` doesn't exempt it from review. In the Claude tab of Claude Desktop on 3P, Auto mode's safety classifier still examines those calls and may block them. An exemption is available, but it ignores the call's arguments and any destructive marking from the server, so it suits only non-destructive tools trusted to run unattended. It takes the form of a `permissions.allow` entry in Claude Code's `managed-settings.json`, next to the `autoMode` block if there is one:

```json
{
  "parentSettingsBehavior": "merge",
  "permissions": {
    "allow": ["mcp__tickets__create_ticket"]
  }
}
```